Jonas already knows which test scenario he wants for his translation plugin and would rather fill in empty files than answer questions about it.

In a terminal, `claude plugin eval init` (Claude Code v2.1.269 or later) normally opens an authoring interview with Claude. With `--bare`, or when no terminal is attached, it skips the interview and writes a blank single-case template. `--bare` produces a blank `prompt.md` and `graders/criteria.md` for the named case. In both situations the case `name` argument is required:

```bash
claude plugin eval init idiom-check --bare
```

The opposite choice is `-i, --interactive`, which requires the interview. Without a terminal, that flag makes the command fail instead of writing a template.